Samir, a platform administrator, turned tracing on in the managed settings he already distributes for Claude Code. Logs and metrics from the desktop app reach his collector, but no traces arrive.

In Claude Desktop on third-party (3P), version 1.52386.0 or later, those settings don't make the decision. Once `otlpEndpoint`, the address of the OpenTelemetry collector, is set, `otlpTracesEnabled` alone determines whether chats, tasks, and Code sessions export traces, which are a beta feature. If the key is unset or `false`, traces stay off even when Claude Code's own settings on the device, including managed settings, turn tracing on.

Samir adds the key where his devices get their Claude Desktop configuration:

```json
{
  "otlpEndpoint": "https://otel-collector.example.com:4318",
  "otlpTracesEnabled": true
}
```

Traces then go to the same endpoint as the logs and metrics.